# Troubleshooting: a `checkout` hook fails on a Claude Code self-hosted runner

**Applies to:** Claude Code self-hosted environments (public beta, Team and Enterprise plans) whose runner uses a `checkout` lifecycle hook in place of its built-in clone and fetch.

The runner treats the hook as failed when it exits 0 without leaving a usable checkout, or exits non-zero with any status other than `108`. What follows depends on the repository's role.

**The session failed and the user sees script output.** The failing repository is one the session pushes results to. The runner fails the session and, on a non-zero exit, shows the tail of the hook's stderr. To make that output useful, print the reason as one short line, print it last, and then exit non-zero. Never print secrets to stderr, and remove `set -x` before deploying.

**The runner reports a missing branch, not my message.** For a repository the session pushes to, the runner reports a missing branch when git's `couldn't find remote ref` appears in roughly the last 4 KB of the hook's stderr. Look for that text in what your git commands printed.

**A `Skipped` step appeared and the session carried on.** The failing repository is one the session only reads from, such as a repository added to a running session. The runner skips it, posts the `Skipped` step, tries to remove anything the hook left at the checkout path, and continues with the remaining repositories. When the step mentions the checkout hook, the detail is in the runner's log on this line:

```text
[runner:warn] checkout hook failed
```

**The repository was read-only, yet the session failed.** Skipping left the session without any repository, and in that case the runner fails the session anyway.